**Worked example: inspecting paused deployments with `anthropic_beta_deployments`**

An engineer who uses the Anthropic Terraform provider (public beta) wants to see which Claude Managed Agents deployments are paused, why they are paused, and which images their opening messages refer to. The `anthropic_beta_deployments` data source accepts an optional `status` filter of `active` or `paused`. That filter cannot be combined with `include_archived`.

```hcl
data "anthropic_beta_deployments" "paused" {
  status = "paused"
}

output "pause_reasons" {
  value = data.anthropic_beta_deployments.paused.items[*].paused_reason
}

output "initial_events" {
  value = data.anthropic_beta_deployments.paused.items[*].initial_events
}
```

**Reading the first output.** The attribute `paused_reason` explains why a deployment is paused, and it has two read-only nested attributes, `error` and `manual`. Inside `error` is a second attribute with the same name, `error`, which holds the failed run's error. To find the specific error type, the engineer looks under `items.paused_reason.error.error`.

**Reading the second output.** The `initial_events` list holds the events sent to each session immediately after creation. For an image in a `user_message` event, the origin is described by the read-only block `items.initial_events.user_message.content.image.source`, which has the nested attributes `base64`, `file` and `url`. An image given by reference to a previously uploaded file is identified by the String `file_id` under `file`. An image to be fetched from an address is identified by the String `url` under `url`.

This gives the engineer the ID at `image.source.file.file_id` or the address at `image.source.url.url`, both relative to the content block.